An unreachable gateway does not undo a stop in the openshell-policy reference for Claude Managed Agents, but a full disk weakens one. If the ledger cannot be written, the stop's steps are still carried out, and the operator is told the stop went unrecorded, which means the dispatcher would go on serving those sessions. If instead a step fails, the stop holds, the remaining steps proceed, no retry happens, and `agentpolicy stop` names the failed steps and returns a non-zero exit code. Each step, in the normal case, is logged to the ledger as a `halt` entry.